**What fields are at the top level of a Bedrock session thread?**

*I'm writing a parser for the thread JSON that Managed Agents returns on Bedrock. Which keys should I expect at the root?*

The sample 200 response for Get Session Thread (Amazon Bedrock), `GET /anthropic/v1/sessions/{session_id}/threads/{thread_id}` in the Claude API's beta Managed Agents interface, shows eleven root keys: `id`, `agent`, `archived_at`, `created_at`, `parent_thread_id`, `session_id`, `stats`, `status`, `type`, `updated_at` and `usage`.

In that sample, `type` is `"session_thread"` and `status` is `"idle"`. Both `archived_at` and `parent_thread_id` are `null`, so let your parser accept null for them. `created_at` and `updated_at` are timestamps such as `"2026-03-15T10:00:00Z"`, and `agent`, `stats` and `usage` are nested objects.